**Q: We host webinars regularly, and each one gets its own subfolder. What's the right Claude Cowork setup so my instructions carry over from one webinar to the next?**

Create a project from the parent folder rather than from one webinar's subfolder. If your files are laid out like `Webinars / apr-platform-overview`, the parent is `Webinars`. A project made from it keeps instructions, memory, and scheduled runs attached, which suits a task you repeat after every webinar, such as drafting a blog post, a LinkedIn thread, and social posts. For each webinar, keep putting the transcript and slides together in one folder that Claude can access through the Claude desktop app.